Halfway through publishing a tide-and-berthing plugin, a marina's build server lost its connection. The next night the same job got a `502`. The developer's key can only write, and he has no idea what landed.

In Claude Platform's Plugins API, both outcomes are uncertain. No response, or any `5xx` other than a `503` with `error_code: "registration_pending"`, means the upload might have been stored, so find out before sending it again. After Create a version, that means listing the plugin's versions and looking for your own among those newer than the `latest_version_id` recorded before the upload.

A `404` almost never means stored. Check the IDs you sent and the other causes of a `404`; if none fits, handle it as a `5xx`.

These checks are reads, so the key needs a read scope alongside `write:plugins`.